**Which release of the TypeScript SDK first let you get at the raw response?**

That was version 0.6.0 of the Anthropic TypeScript SDK (anthropic-sdk-typescript), released on 2023-08-12. Its client gained support for accessing the raw response object, meaning the response to the request itself and not only the result taken from it. If a project is pinned to something in the 0.5.x line, such as 0.5.8 from 2023-07-22, it predates this addition and would need at least 0.6.0. Don't confuse this with the later stream features. The stream `.withResponse()` method arrived in 0.35.0 (2025-01-21), and the stream `response` property was exposed in 0.36.0 (2025-01-23).